Priya, a postdoc in an immunology lab, keeps a messy folder of bookmarked tutorials, one for each neural-network method she might need for her single-cell experiments. She would like to add one thing to Claude rather than collect a separate helper for every method.

The scVI-Tools skill bundle fits. It is a single skill for Claude that provides access to deep learning-based single-cell analysis using scvi-tools and the scVerse ecosystem. Although it is called a bundle and spans many models, Priya installs only one skill, named scvi-tools, which she downloads as a ZIP file. In Claude.ai she opens skills, selects Add, and uploads that ZIP. In Claude Code she would instead unzip it on her own computer so that its file sits at `~/.claude/skills/scvi-tools/SKILL.md`.